**Where to add text so that cached tokens are still read**

To insert a short instruction or status update into a long cached conversation on the Claude Messages API, choose a position that leaves the cached prefix untouched. In October 2026, Anthropic added 25 tokens to a 101,000-token conversation on Claude Haiku 5.5, Claude Sonnet 5.5, Claude Opus 5.5 and Claude Fable 5.1. Two placements wrote nothing but those new tokens and read everything else from the prompt cache: the end of the newest user turn, and a mid-conversation system message.